**The progress label in my UI reads "Round 0" and is always one behind. I'm printing the round number from Claude Managed Agents grader events as is.**

The `iteration` field counts from 0, so the grader's first pass over an outcome's work is `iteration: 0`, the second is `iteration: 1`, and so on. Add one for display, as in this Python, where `event` is a dict:

```python
label = f"Round {event['iteration'] + 1}"
```

In Managed Agents (beta), two outcome events carry the field. `span.outcome_evaluation_start` marks the grader beginning to score that iteration against your rubric, and `span.outcome_evaluation_end` marks it finishing. Use the start event to show a round as in progress and the end event to show its `result`.